Telling Claude exactly where to look and what needs tracking is the key to getting a consolidated project tracker in Claude.ai. For Gmail, that can mean a time window and a search term, such as the past 2 weeks and "Project Hermes". For Slack it can mean a channel name like #hermes-sprint, and for Google Drive a folder such as "Project Hermes", with recent calendar meetings added to the list. This specificity is what makes a good status-tracker prompt.